An iOS app built on the Zoom Video SDK has two sides to keep compatible: the SDK in the app, and the claims, meaning the fields inside a token, on the backend. The recommended practice is to hold both to the same release train, that is, the same line of releases. This recommendation is the first of three compatibility notes in "iOS Versioning and Compatibility", a reference file of the video-sdk skill in the Zoom plugin for Claude, published in the anthropics/knowledge-work-plugins repository on GitHub.